Question 4 in the `/scaffold-commerce-agent` interview (commerce-builder plugin, repository anthropics/commerce-agents) asks how the agent's requests reach the model. It offers three answers. The Anthropic API is the default. A cloud platform is the second, and `docs/deployment.md` in the repository gives the client class and model ids for it. A gateway is the third, on the condition that it serves `/v1/messages` with streaming.